**Q: Claude used to chime in on our team's Slack channel without being tagged, and then it seemed to stop following along. Is there a Claude Tag mode that keeps it reading?**

Yes, `always_awake`. The Claude Tag API (beta, Claude Enterprise only) controls participation through `reply_mode`, an object such as `{"type": "mention_only"}`. Under `automatic` (**Respond automatically** in claude.ai), Claude reads the channel and replies when it can help, but it can stop reading a quiet or busy channel on its own. **Always awake** behaves like `automatic` except that Claude doesn't stop reading on its own:

```json
{"type": "always_awake"}
```

This mode might not be available in a given channel.